Why would a Safety Case summary vanish from your S3 bucket while the response your team wrote is still there years later? The two files fall into different retention classes. Summaries share a 28-day expiry with Transcripts, followed 3 days afterward by removal of their earlier versions. Responses and the other Safety Case files run for 2,555 days (about 7 years), and a superseded version survives that many days from the moment it ceases to be current. These periods are set by the bucket's lifecycle rules in customer-owned storage, part of the Enterprise Frontier Safeguards beta.